`prompt_cache.ttl` in Claude Code's status line JSON gives the cache lifetime of the current cached prefix, either `"5m"` or `"1h"`. `prompt_cache.expires_at` marks when that prefix leaves its TTL and goes cold. It uses Unix epoch seconds, the same unit as `rate_limits.*.resets_at`, and it's `null` when the last response reported no cache tokens. The `prompt_cache` object requires Claude Code v2.1.251 or later.